Every hour, a cron job at a bike-sharing company fetches a signed statement from an internal service and writes it where the rebalancing agents' server can read it. The model proxy accepts that statement as is. The developer wants the job gone.

A self-hosted Claude Managed Agents server can call the service itself. With `inference.provider: gateway` and `inference.credentials.supplier: oauth_exchange`, the server gets a signed assertion from an HTTP callback. Two settings are required: `inference.credentials.assertion.url` (`CMA_INFERENCE__CREDENTIALS__ASSERTION__URL`) and `inference.credentials.assertion.auth.type`, which says how the server authenticates to the callback.

```yaml
inference:
  credentials:
    supplier: oauth_exchange
    assertion:
      url: "https://signer.example.com/assertion"
      auth:
        type: bearer_file
        token_file: /run/secrets/signer-token
```

The `inference.credentials.exchange` group is optional. It is absent here, so the gateway receives what the callback returns. If the proxy later demands OAuth tokens, adding that group makes the server trade the assertion for a token at `exchange.token_url`.